# Field by field: the `bundle_domain` object in Claude Tag

A domain entry is the rule in a Claude Tag Bundle that allows or blocks Claude's requests to hosts. The Claude Tag API (beta, Claude Enterprise organizations only) represents it as a `bundle_domain` object. This Python call supplies only a Bundle ID, a host, and an action:

```python
import anthropic

client = anthropic.Anthropic()

domain = client.beta.organization.claude_tag.bundles.domains.create(
    "capp_011CZkZjLP1cWxj5EtMmdgbq",
    match={"hosts": ["status.example.com"]},
    action={"type": "allow"},
)
```

The entry comes back with an ID and its defaults filled in:

```json
{
  "type": "bundle_domain",
  "id": "apr_01Tk7mWb4XcQ9dF2yLs8Vn3e",
  "bundle_id": "capp_011CZkZjLP1cWxj5EtMmdgbq",
  "match": {
    "hosts": ["status.example.com"],
    "ports": [443],
    "methods": ["GET", "HEAD", "OPTIONS"],
    "path_patterns": null,
    "condition": null
  },
  "action": { "type": "allow" },
  "read_only": false,
  "created_at": "2026-12-16T10:12:45Z",
  "updated_at": "2026-12-16T10:12:45Z"
}
```

- **`id` and `bundle_id`** identify the entry (`apr_` prefix) and its Bundle (`capp_` prefix).
- **`match.hosts`** names the hosts. Matching subdomains takes a wildcard host.
- **`match.ports` and `match.methods`** show the allow defaults: port 443 and three methods. If the environment (Claude's sandbox) already allows the host, the entry can take access away, such as by refusing `POST` or breaking client certificates. Any method or port that must keep working belongs in these fields.
- **`match.path_patterns`** is null here. Adding path patterns restricts the entry to some paths.
- **`match.condition`** is also null for an allow entry given only hosts.
- **`action`** holds the type, which is `block` when the same call sends `action={"type": "block"}`.
- **`read_only`, `created_at`, and `updated_at`** complete the object.

To fetch the entry later, pass its ID positionally and the Bundle ID by keyword:

```python
domain = client.beta.organization.claude_tag.bundles.domains.retrieve(
    "apr_01Tk7mWb4XcQ9dF2yLs8Vn3e",
    bundle_id="capp_011CZkZjLP1cWxj5EtMmdgbq",
)

print(domain.match.hosts)
```